**Q: I assumed nothing in the Swagger Contract Testing plugin runs locally and that it only acts when I ask it something. Is that true?**

No, on both counts. The Swagger Contract Testing plugin in the Claude marketplace includes a component named Smartbear, which its listing marks as "Runs on your computer". The plugin also comes with two hooks, meaning pieces that are triggered by an event rather than by a direct request. The PostToolUse hook runs after a tool call. The SessionStart hook runs when a session starts. These sit beside the plugin's skills and agents for PactFlow and Pact contract testing.